At a subscription meal service, the finance lead trusts the revenue dashboards that her analysts built on Dremio. She worries that an AI agent asked about revenue would define the term differently from those dashboards.

Dremio's answer appears in its Dremio Cloud listing in the Claude marketplace. The listing says AI agents using Dremio's Model Context Protocol (MCP) server benefit from "the same semantic consistency and performance that teams rely on for analytics and BI." BI stands for business intelligence, the kind of reporting her dashboards provide. The listing also describes how agents reach the data: they go through Dremio's unified semantic layer and respect shared business definitions, interacting with data exactly as users do in Dremio. On Dremio's account, an agent respects the shared definition of revenue, and Dremio makes the same claim of parity for performance.